**Ever since I configured `claudeCode.claudeProcessWrapper`, my VS Code conversations open in Manual even though `~/.claude/settings.json` says otherwise. What changed?**

Setting `claudeCode.claudeProcessWrapper` changes how the Claude Code VS Code extension picks a starting permission mode. Two of its usual inputs stop counting: `permissions.defaultMode` (from managed settings or `~/.claude/settings.json`) and the built-in default for your plan, provider, and organization settings. With nothing else in play, conversations begin in Manual, the mode whose config value is `default`.

Two routes still work. You can set `claudeCode.initialPermissionMode` in VS Code user or remote settings, for example to `acceptEdits`. Or you can leave that unset and pick Manual, Accept edits, or Auto from the mode indicator at the bottom of the prompt box, which new conversations then reuse. Auto has to be chosen the second way, since the setting rejects `auto`.